Claude Code is described in the Claude Agent SDK cookbook README, `claude_agent_sdk/README.md` in anthropics/claude-cookbooks, as one of Anthropic's most successful products. The README says that this is not just due to its state-of-the-art coding capabilities. In the README's view, the true breakthrough lies in something more fundamental: "Claude is exceptionally good at agentic work".